**Briefing for Engineering Administrators: Controls in Kilo by Anaconda**

*Subject.* Kilo by Anaconda is an AI coding agent on the Claude marketplace. Its listing says teams run it with Claude models for pull request reviews, refactors and multi-step changes, and that the work remains grounded in the team's codebase, environments and approved models. The points below cover what an organization controls.

*Policy settings.* The listing calls governance "built in." An organization configures three things once: model allowlists (the lists of models it permits), regions and team budgets. With those in place, the listing says, developers can use approved models without filing a request.

*Identity.* According to the listing, SSO (single sign-on), OIDC (OpenID Connect) and SCIM (System for Cross-domain Identity Management) are already set up.

*Oversight.* Two abilities fall under what the listing calls audit and cost control. One concerns the code: users can see the changes the agent made and the reasons for them. The other concerns money: spend can be tracked for each team.

*Billing.* Kilo by Anaconda supports linked billing, which is in beta. The condition is that Anthropic bills the organization's Claude Platform account directly. Where that holds, the organization can be linked in Kilo by Anaconda, and from then on Anthropic bills it for the Claude usage there.